Claude Mythos 5 became available in Claude Security according to an Anthropic changelog entry dated August 21, 2026. The release was a public beta, and the teams that could use it were security teams on Claude Enterprise plans. Anthropic tagged the entry with the department Security and the account type Enterprise, and marked it as Beta.